Documents that stay inside the organization, namely internal memos, HR summaries and leadership briefings, can be drafted without the attorney-review confirmation required of non-lawyers for outside replies. They remain subject to the warning that putting a header on a document does not by itself establish privilege. Both rules come from the internal-investigation skill in Anthropic's employment-legal plugin, part of the claude-for-legal repository, and concern its external-response gate.